**Helping Claude Code locate a failure quickly**

To reach the code behind a failure fast, Claude Code relies on precise pointers: which file was involved, which line, and what the message said word for word. A paraphrase such as "something broke in validation" leaves those pointers out. When asking for a fix, a developer should therefore copy the whole stack trace into the conversation and resist shortening it. Among the prompting habits recommended for Claude Code, this one is called giving it the error, verbatim.